**Q: The Small Business plugin's style has a "status pill", so that's a fully rounded badge, right?**

Despite the name, it isn't. The artifact style guide of Anthropic's Small Business plugin describes a small stamp-like tag, not a rounded pill-shaped badge. It is rectangular with a 3px radius, uppercase and letter-spaced, in weight-600 `--text-xs` body font.

```css
.status {
  display: inline-block;
  padding: 0.15rem 0.55rem;
  border-radius: 3px;
  font: 600 var(--text-xs) var(--font-body);
  text-transform: uppercase;
  letter-spacing: 0.04em;
}
.status--good { background: var(--good-soft); color: var(--good); }
.status--warn { background: var(--warn-soft); color: var(--warn); }
.status--critical { background: var(--critical-soft); color: var(--critical); }
```

Only semantic colors are allowed, meaning the good, warn and critical tokens. Each modifier class sets the semantic color as text on its matching `-soft` background. The guide's sample labels are "On track", "Review" and "Overdue".